**Design note: the wording of errors from a browser executor**

In the Claude API browser use tool (`browser_toolset_20260801`), the executor is your code that performs Claude's member tool calls in a real browser. Its error messages have a reader: Claude takes in the text and adjusts its next step. A good design gives each failure class a specific message.

| Situation | Example text |
| --- | --- |
| Navigation timeout | `Error: Navigation to https://example.com/status timed out after 30 seconds. The page may be unavailable.` |
| Stale or unknown element reference | `Error: ref_3 is stale or not found on the current page. Re-read the page to get fresh references.` |
| Refused URL scheme | `Error: Navigation refused. Only http and https URLs are allowed.` |
| Member disabled or not implemented | `Error: javascript_exec is not enabled in this environment.` |
| Skipped after a failure earlier in the turn | `Not executed: an earlier action in this turn failed.` |

Compare the first row with `Error: navigation failed`, which names neither the URL nor the cause and leaves Claude nothing to act on. The stale-reference message goes further and states the remedy.

All five share one envelope, so a single helper can produce them: a `tool_result` with the call's `tool_use_id`, `"toolset_name": "browser"`, `is_error: true`, and the message as text content. The helper must never attach a `browser_state` block, the structure that reports tabs and state changes, because error results carry none. A tab opened during a failed call shows up in the `tabs` inventory of the next successful result.

The last row is sent once per skipped call. When a `left_click` on a stale reference fails, the `type` and `key` calls behind it each receive that text in a separate error result.